# MCP connections in Claude Code 2.1.274

Claude Code, Anthropic's agentic coding tool, connects to MCP (Model Context Protocol) servers that supply it with tools. Version 2.1.274 changed how long a session waits for those servers, which client talks to them, and which server entries are accepted.

**Waiting at startup.** The release added the environment variable `CLAUDE_CODE_MCP_STARTUP_WAIT_MS`. It sets an upper bound on how long the first non-interactive turn waits for MCP servers that are still connecting, and the value `0` means the turn does not wait. A separate improvement applies to sessions run with `--input-format stream-json`. Their first turn used to wait up to 2 seconds for still-connecting servers whose tools are deferred by tool search. That wait was removed, and the tools arrive on a later turn.

**Client and negotiation.** Installs on Bedrock, Vertex and Foundry, along with installs that have telemetry disabled, moved by default to the v2 MCP client and to MCP 2026-07-28 negotiation with direct HTTP servers. Other installs already worked this way. The release names two opt-outs:

```bash
MCP_SDK_GENERATION=v1
MCP_PROTOCOL_NEGOTIATION=legacy
```

**In-process servers.** An MCP entry can carry this field:

```json
"type": "sdk"
```

Starting with 2.1.274, such an entry is skipped with a warning when it appears in `.mcp.json`, in settings, in a plugin or in an agent file. The reason is that only an SDK host application can register in-process servers.